**Granting a tool's directory under `%LOCALAPPDATA%` in srt on Windows**

A tool's directory under `%LOCALAPPDATA%` or `%LOCALAPPDATA%\Microsoft` can be granted to a session of Anthropic Sandbox Runtime on Windows (alpha) as long as a certain store is not present in it. srt looks for that store at the start of each session rather than continuously, and write roots kept from earlier sessions are examined too. If an existing path cannot be listed, it is turned down as though the store were there. The store is `EBWebView`, the subject of the profile grant's two wildcard exclusions.